**Questions about the container image for memory-enabled self-hosted sessions (Python SDK)**

*What runs inside the container?* With Claude Managed Agents (beta) and a `self_hosted` environment, tools execute on your infrastructure. In the sandbox-per-session pattern, a poller on the host claims a work item and starts one container, where the SDK's `EnvironmentWorker` services that item and mirrors attached memory stores (file collections stored by Anthropic) under `/mnt/memory`.

```python
import asyncio, contextlib, signal
from anthropic import AsyncAnthropic
from anthropic.lib.environments import EnvironmentWorker


async def main() -> None:
    async with AsyncAnthropic() as client:
        task = asyncio.create_task(EnvironmentWorker(client, workdir="/workspace").handle_item())
        loop = asyncio.get_running_loop()
        for signum in (signal.SIGINT, signal.SIGTERM):
            loop.add_signal_handler(signum, task.cancel)
        with contextlib.suppress(asyncio.CancelledError):
            await task


asyncio.run(main())
```

*Why is `AsyncAnthropic()` empty?* The worker authenticates with the per-session work secret, so the client gets no credential. `handle_item()` needs no arguments either, because it reads the forwarded `ANTHROPIC_*` variables, `ANTHROPIC_WORK_SECRET` among them.

*And if the secret isn't forwarded?* As long as memory support is on, a work item that has no `secret` fails when its session has stores attached. The worker does not fall back to running without memory.

*Must `/mnt/memory` be a host volume?* No. The image needs that path to be writable, but a bind mount is unnecessary: changed files are uploaded before the sandbox exits, and throwing the sandbox away leaves nothing behind to clean.

*What do the signal lines buy me?* They convert SIGINT and SIGTERM into `task.cancel`, and `contextlib.suppress(asyncio.CancelledError)` lets `main()` finish after the cancelled task unwinds. A cancelled worker still uploads memory changes. A killed one does not, so end a container early with one of those signals.